`additionalRedirectReferrerHosts` is a string attribute of `inferenceIdpOidc`, the OpenID Connect identity provider object in Claude Desktop on 3P (since version 2.7032.0). It holds space-separated hostnames that the app accepts as the referrer of the sign-in callback, in addition to the host of the authorization URL. When the app rejects a sign-in callback because of its referrer, the app log names the rejected host, and that hostname is the one to add.

```json
{
  "inferenceIdpOidc": {
    "clientId": "<client-id>",
    "issuer": "https://<issuer-host>",
    "additionalRedirectReferrerHosts": "<host-1> <host-2>"
  }
}
```